"Webhook failure" is the Inference hooks term for a call to your AI security server that yields no valid verdict. The category covers timeouts, unreachable endpoints, any non-200 status including redirects, and response bodies that are unparseable or oversized. None of these is ever converted into a deny. The outcome comes from the failure handling setting of the Claude Enterprise organization (the feature is limited to such organizations): the request or file is either blocked or allowed to proceed without inspection.